`evidence-sources.md`, a reference file for the breakdown-diagnosis skill in Anthropic's Claude for Manufacturing plugin, makes a claim about MTTR (mean time to repair). It states that "MTTR's largest component is usually not the repair." The larger share, according to the file, goes to diagnosis, meaning the work of figuring out what is actually wrong with the machine. The file adds that each minute spent diagnosing is a minute in which the plant is not producing.